Every refusal from a campground reservation tool looks the same: its developer wrote one catch-all error for anything that goes wrong with access. The tool is an MCP server, a server that agents call to use tools, and its callers are agents in a self-hosted Claude Managed Agents deployment.

Those agents carry access tokens that the deployment obtains by trading workload authorization grants, which are JWTs it signs, at an OAuth authorization server. The MCP server must verify or introspect each token before it acts, checking the issuer, expiry, scope, and audience.

The catch-all then splits in two. A request with no token, or with an invalid one, gets `401`. A request whose token lacks the needed scope gets `403`. Both answers belong before the tool starts. Once a tool is running, a failure is reported as a tool error, because the deployment can otherwise send the request again.